Multilingual ticket classification with Claude works without separate models for each language and without extensive translation processes. Claude can classify support tickets in various languages through its own multilingual capabilities, which streamlines support for a global customer base. Traditional machine learning approaches typically need one of those two things, a separate model or extensive translation, for every language they support.